**Why repeated structured output calls in C# share one read-only schema**

To allocate less memory on every structured output call, the Anthropic C# SDK began inferring a type's schema a single time and reusing it afterward. Callers receive one and the same `Schema` instance on subsequent calls for a given `T`, and that instance is read-only. This behavior was introduced on 2026-12-09 in version 13.19.0 and applies to two helpers, `CreateJsonFormat<T>` and `CreateBetaJsonFormat<T>`.